Before anything in a slow Claude API application is changed, someone has to read the calling code and whatever timing logs exist. That reading costs no API money and shows which wait people feel and which part of the task consumes the seconds. A project lacking an eval of answer quality can still get this far, and can also receive candidate options and draft diffs, which remain proposals. This first step is called profiling, and a bare `/claude-api latency-optimize` begins with it.